Filling in a setup checklist, a developer at a parking-garage operator has three items from the company's OAuth administrator: an issuer URL, a client ID, and the address of the MCP server for gate tools. The question is how these map onto self-hosted Claude Managed Agents.

They form one entry of `agent_identity.wag.authorization_servers`, the file-only list of OAuth authorization servers that the server asks for an agent's access token. An entry has four fields, none with a default:

- `issuer` (required): the exact issuer URL in the authorization server's metadata.
- `urls` (required): the URL prefixes of the MCP servers that it protects.
- `client_id` (optional): the OAuth client ID, set if the authorization server needs a registered client.
- `allowed_step_up_scopes` (optional): values beyond the credential's scope that an MCP server can request.

The administrator doesn't need to issue a client secret. The agent identity signing key authenticates the client, so no secret exists.